**The content list in the workflow playback example**

The `content` list in the playback example of Anthropic's May 13, 2026 article "Best practices for computer and browser use with Claude" forms the user message that replays a recorded workflow. It opens with two text blocks: the user's prompt, then the playback context explaining the demonstration. Each step that has a screenshot adds a text label followed by a base64 JPEG image block.

```python
content = [
    {"type": "text", "text": user_prompt},
    {"type": "text", "text": generate_playback_context(workflow.steps)},
]

for i, step in enumerate(workflow.steps):
    if step.screenshot:
        content.append({"type": "text", "text": f"[Step {i+1}: {step.description}]"})
        content.append({
            "type": "image",
            "source": {"type": "base64", "media_type": "image/jpeg", "data": step.screenshot},
        })
```